A worker is the executing half of a self-hosted sandbox in Claude Managed Agents (beta). You run this program yourself. It performs the agent's bash and file tool calls on your machines, returns each result, and can serve custom tools as well. Memory stores are downloaded to `/mnt/memory/` and synced by the worker, except on Claude Platform on AWS and Claude Models on Google Cloud (Anthropic managed), where only cloud environment sessions can use them. The worker does not host the model: Claude stays on Anthropic's side and determines the next tool call.